Six components surround the main agent in one architecture diagram from Anthropic's claude-cookbooks repository. Memory is supplied by a `CLAUDE.md` file, written in Mermaid as `Chief --> Memory[CLAUDE.md]`. A directory named `financial_data/` is attached as `Chief --> FinData[financial_data/]`. The remaining four are tools, slash commands, output styles and hooks. Every one of these links begins at the node `Chief`, the node that the user also talks to, and its label is the Chief of Staff Agent, a Claude Agent SDK example.